An internal tool that writes small code patches for a game studio runs on Claude Fable 5.1 and solves nearly everything it is given. The lead wonders whether the studio is paying for capability that its tasks never use.

That is worth testing. When two Claude models both largely saturate a workload, meaning both score near the top of what the tasks allow, the lower tier can match the higher one for much less. On one Anthropic coding subset, the model one tier below Claude Fable 5.1, at its default effort, matched Claude Fable 5.1 for a fraction of the cost.

The result came from one subset, so the studio needs its own numbers. Sweep effort on Claude Fable 5.1 first. If `low` passes the eval, try the tier below at that tier's default effort and compare cost per completed task, paying attention to the hardest patches.